**How do I describe one of my functions to Claude so that it knows the arguments?**

Define a client tool, meaning a tool your code runs, and pass it in the `tools` array of a Claude Messages API request. The definition has a `name`, a `description`, and an `input_schema` that lists the input properties and which are required. In Python:

```python
weather_tool = {
    "name": "get_weather",
    "description": "Get the current weather in a given location",
    "input_schema": {
        "type": "object",
        "properties": {
            "location": {"type": "string", "description": "City and state"},
        },
        "required": ["location"],
    },
}

response = client.messages.create(
    model="claude-opus-5-6",
    max_tokens=1024,
    tools=[weather_tool],
    messages=[{"role": "user", "content": "What is the weather in San Francisco?"}],
)
```

A call to the tool comes back with `stop_reason: "tool_use"`; you run it and return the result.